**Does Anthropic's Terraform provider only do agents, or admin things too?**

*We're deciding whether it's worth adopting. I've seen an agent example, but half of what we click through is organization setup.*

It handles both kinds. The Anthropic Terraform provider manages Claude Platform resources as code, and that includes organization resources as well as Claude Managed Agents resources such as agents and environments. Once a resource is defined in your configuration, a change to it follows the path that you already use for other Terraform infrastructure: someone reviews the edit, `terraform plan` shows what would happen, and `terraform apply` carries it out.

Factor two conditions into the decision. The provider is in beta, so resource types and their arguments can still change. Managed Agents resources also require an organization that has access to Claude Managed Agents.